While writing typed models for her game studio's backend, Keiko reaches the part of a session that lists the helper agents a lead agent may start. She wonders whether each item in that list needs a type of its own.

In the Claude Managed Agents beta API for Amazon Bedrock, each item is a `BetaManagedAgentsBedrockSessionRosterEntry`, a session-resolved multiagent roster entry. It is defined as a `BetaManagedAgentsBedrockSessionThreadAgent`:

```
BetaManagedAgentsBedrockSessionRosterEntry = BetaManagedAgentsBedrockSessionThreadAgent
```

Keiko can therefore treat the roster entry as the thread agent type under another name. These entries appear in the `agents` array of `BetaManagedAgentsBedrockSessionMultiagentCoordinator`, whose `type` is `"coordinator"`. That array holds the full `agent` definitions the coordinator may spawn as session threads.